**Q: Checking my understanding of the playground diff reviewer: if I clear out a comment and save it, the comment gets removed?**

That's right. In the playground skill's diff review template (playground plugin, anthropics/claude-plugins-official), `saveComment(lineId)` trims the textarea value. A non-empty result is stored in the `comments` object, which maps line identifiers to comment text, and an empty result deletes that line's entry. Because of the trim, whitespace alone counts as empty. In both cases the function then calls `renderDiff()` to re-render and show the comment indicator, and `updatePromptOutput()` to refresh the prompt.

```javascript
function saveComment(lineId) {
  const textarea = document.getElementById(`textarea-${lineId}`);
  const comment = textarea.value.trim();

  if (comment) {
    comments[lineId] = comment;
  } else {
    delete comments[lineId];
  }

  renderDiff(); // Re-render to show comment indicator
  updatePromptOutput();
}
```